**Local setup for validate-plugins**

The `validate-plugins` action in anthropics/claude-plugins-community, which validates Claude plugin marketplace repositories, can be run locally. Setup consists of exporting five environment variables and creating the temp directory, after which the action's scripts are run with bash.

```bash
export ACTION_PATH=.github/actions/validate-plugins
export VALIDATE_TMP=/tmp/validate-plugins
export BASE_REF=origin/main
export MARKETPLACE_PATH=.claude-plugin/marketplace.json
export ALLOWED_HOSTS="github.com gitlab.com bitbucket.org"
mkdir -p "$VALIDATE_TMP"
```